**Q: Aren't cancelling and deleting a message batch the same call? I assumed `delete` covered both in the Anthropic TypeScript SDK.**

They are two separate methods on `client.messages.batches`, with different HTTP verbs, paths and return types. Cancelling is a POST to a `/cancel` sub-path and returns a `MessageBatch`. Deleting is an HTTP DELETE on the batch's own path and returns a `DeletedMessageBatch`.

```
client.messages.batches.cancel(messageBatchID, { ...params }) -> MessageBatch
// POST /v1/messages/batches/{message_batch_id}/cancel
client.messages.batches.delete(messageBatchID, { ...params }) -> DeletedMessageBatch
// DELETE /v1/messages/batches/{message_batch_id}
```

The argument lists match, with the batch ID first and a parameters object second, so the method name is what decides which request goes out.